**Q: Rank these by damage to my Claude prompt cache: renaming a tool parameter, forcing a tool with `tool_choice`, attaching a photo.**

A: Renaming the parameter is the worst. The cache is built in the order `tools` → `system` → `messages`, and a change at one level invalidates that level and every level after it. Modifying a tool definition (its name, description or parameters) hits the first level, so the tools, system and messages caches are all invalidated.

The other two tie for second. Changing the `tool_choice` parameter affects only message blocks, and so does adding or removing an image anywhere in the prompt. In both cases the tools and system caches remain valid while the messages cache is invalidated.